`truncated: true` is how an MCP Events server reports that it couldn't serve events from the position a client asked for. In this Beta extension, a client should durably store the latest cursor (the server-defined stream position) for each subscription and resume from it after a restart. When the response is marked `truncated: true`, the client should treat it as a possible gap. If the gap matters, the client re-reads authoritative state using tools.